# Review of a Claude for Government rollout plan

A tenant administrator whose own email address is at `contractor.example` drafted this plan for the agency's Claude for Government tenant:

1. Claim and verify `example.gov`.
2. Request a second set of admin portals for a second domain.
3. Connect single sign-on personally.
4. Save a SAML connection as a backup to the OpenID Connect (OIDC) one.

**Step 1 risks a lockout.** Administrators should verify the domain of their own address first, or they can lose access. The agency doesn't own `contractor.example`, so the Anthropic representative should be contacted before any domain is verified. Also check whether Anthropic registered `example.gov` during onboarding, which makes it verified already. Otherwise the sequence is **Claim a domain**, **Claim**, publish the DNS TXT record shown, and **Verify now** once it is live.

**Step 2 should be dropped.** A tenant can have several domains, each verified domain belonging to just one tenant, but it keeps one set of admin portals. Routing rules decide each person's organization.

**Step 3 is missing a prerequisite.** Single sign-on requires a verified domain plus a tenant administrator with an address at one. If there is none, add one by email address and have them sign in first.

**Step 4 would overwrite the OIDC connection.** One protocol is active at a time, so saving the **SAML** tab replaces the **OIDC** configuration immediately for everyone, the saver included. The available safeguards are **Test sign-in**, which checks your own account while you stay signed in, and the emailed sign-in link for Primary Owners and tenant administrators.